**Q: I assumed a Claude Code runner pool update event always shows the old name next to the new one, but `previous_display_name` is missing on some of ours. Is the feed dropping data?**

Nothing is being dropped; that field is optional by design. The `claude_code_runner_pool_updated` activity in the Compliance API feed (`GET /v1/compliance/activities`) records that a self-hosted runner pool's settings were updated. It carries `runner_pool_id`, which identifies the pool, and `display_name`, which is the pool's name after the update. `previous_display_name` is absent in two cases: the update left the name unchanged, or the earlier value was unavailable. Because of that second case, a missing `previous_display_name` does not prove that the pool kept its name.